The record of an eligibility list check has three parts for each customer ("end customer"): the list version's ID, the date, and the result. A company on Claude Platform needs that `elst_` ID later, to mark the end customer as eligible for zero data retention (ZDR). The match doesn't switch ZDR on by itself. The company also has to mark the end customer and separate their traffic, while the end customer has nothing to do.